On her first day maintaining a community theatre's script-reading assistant, a volunteer finds that nobody recorded which plays were ever sent to Claude. She wants a quick printout of everything stored before she changes any code.

The Files API, Claude's store for uploaded files, can be enumerated from the Claude API TypeScript SDK. Calling `client.files.list()` needs no arguments, and its result is an async iterable, so a `for await` loop receives one file object per pass. Each object carries `id`, `filename` and `size_bytes`.

```typescript
import Anthropic from "@anthropic-ai/sdk";

const client = new Anthropic();

for await (const f of client.files.list()) {
  console.log(`${f.id}: ${f.filename} (${f.size_bytes} bytes)`);
}
```

Listing is a free operation. Her project must be on `@anthropic-ai/sdk` 0.119.0 or later, where no beta header is used for files. The Files API does not exist on Amazon Bedrock or Google Vertex AI.